Writing up a problem report for Anthropic, the maintainer of a co-working space's booking assistant has only a rough time and a screenshot to point at the call in question.

What Anthropic asks for is the request ID. The Claude API returns it in the `request-id` response header, and the Anthropic TypeScript SDK copies that value into the `_request_id` property of the object that most methods return. It looks like `req_018EeWyXxfu5pfWkrYcMdjWG`. Saving it beside each booking conversation means a future report can name the exact request:

```typescript
const message = await client.messages.create({
  max_tokens: 1024,
  messages: [{ role: "user", content: "Is room B free at 3?" }],
  model: "claude-opus-5-6"
});
console.log(message._request_id);
```

The property sits on the top-level object only. A stream from `client.messages.stream()` exposes the ID as `stream.request_id` instead.